Live transcription in the Zoom Video SDK for Web does not require translation. "Translation is optional" is one of the key points in the Zoom plugin's transcription guide in Anthropic's knowledge-work-plugins repository. When an app does want captions in a different language, such as Spanish, it passes a `LiveTranscriptionLanguage` value to the transcription client's `setTranslationLanguage()` method.

```javascript
import { LiveTranscriptionLanguage } from '@zoom/videosdk';

const transcriptionClient = client.getLiveTranscriptionClient();

// Translate transcriptions to another language
await transcriptionClient.setTranslationLanguage(
  LiveTranscriptionLanguage.Spanish
);
```